**New to the Claude API here. People keep mentioning "aliases" and "pinned snapshots" when they talk about model names. Where do I learn what those mean?**

Read the Claude Platform page titled "Model IDs and versioning", located at https://platform.claude.com/docs/en/about-claude/models/model-ids-and-versions. It explains how all three things work: model IDs, aliases, and pinned snapshots.

A model ID is the string that identifies a model on a platform, and it can vary between platforms. Claude Mythos 5, which is limited to organizations verified through Anthropic's verification programs, is `claude-mythos-5` on the Claude API and `anthropic.claude-mythos-5` on Amazon Bedrock. For how aliases and pinned snapshots fit in alongside IDs like these, the versioning page is the reference to use.